A bookstore chain's developer adds five GitHub repositories to the ones Claude may only read. The request is refused because Claude already has write access to one of them, the point-of-sale code, and the team relies on that access staying as it is.

The request changes a Bundle's repository lists through the Claude Tag API, a beta available only to Claude Enterprise organizations. It sent just `read_only_repositories`, and an added entry names a writable repository, which produces `repository_writable` with status `400`.

To leave the access level untouched, the developer reads `error.details.repositories`, removes those entries from the list, and sends what remains. The point-of-sale repository keeps write access.

The opposite error works the same way. After `repository_read_only`, which follows a request with only `repositories`, dropping the listed entries keeps read-only access. Sending both lists is the route for actually changing the level.